Subscribing to an upstream event through the Beta MCP Events extension requires a client to know two things about the event type: which arguments are valid and which delivery modes are available. The `inputSchema` of the type answers the first question, and the client checks its arguments against it. The type's `delivery` list answers the second, and the client's chosen mode has to come from there. Both arrive in the response to `events/list`, the call a client makes first.